**Following one request through a Legacy ZDR organization**

Picture a single call to `/v1/messages` from a back end whose organization has legacy zero data retention (Legacy ZDR). Under that arrangement, Anthropic does not store customer prompts or responses at rest once the API response has been returned, except where needed to comply with law or combat misuse. Whether this call gets that treatment is settled at several points.

*On arrival, the feature matters.* Legacy ZDR applies to the Claude Messages and Token Counting APIs, but only for the features that Anthropic's feature eligibility table lists as eligible. HIPAA readiness, the arrangement for protected health information, is scoped the same way: it covers eligible features of the Claude API at `api.anthropic.com`. If the call turns on code execution, it leaves Legacy ZDR. That feature is marked "No" in the table, and using `/v1/messages` does not change the result.

*At model selection, the model matters.* Covered Models require 30-day data retention unless the organization qualifies to use them with zero data retention. The Legacy ZDR rule is defined separately for each of these models, so look up the one the request names.

*When data goes elsewhere, the recipient matters.* If the application passes content to a third-party website, tool or integration, Legacy ZDR does not govern what that service does with it. Some such services have comparable offerings, and each one's data handling practices need their own review.

*After the response, two cases remain.* Flagged content and legal holds are outside Legacy ZDR. They fall under retention that applies whichever arrangement the organization has.